Mei administers Anthropic access for a university research group. She extended an automated login to a new team's workspace and wonders whether the machine account behind it needs anything further before it can get tokens there.

The answer depends on how the federation rule, the rule binding an external OIDC identity to Anthropic, is enabled. The Anthropic Terraform provider's `anthropic_federation_rule` documentation (public beta) says that for rules enabled via `workspace_ids` or `applies_to_all_workspaces`, the target service account must be a member of the workspace that the minted token is scoped to. The account is implicitly a member of the default workspace, so the check matters for the others. Rules that carry only the legacy `workspace_id` binding do not enforce this requirement. Because Mei listed the new workspace in `workspace_ids`, the service account has to be a member of it.